In the `quote-build` skill of Anthropic's Claude for Manufacturing plugin, every quote revision goes through the gate, meaning the estimator's release. The skill treats a revision as "a customer-facing document like any other." It is drafted, shown with its diff, and released by the estimator. Nothing goes out because it is the second version of something already approved.